**Q: My error handler for archiving Claude API service accounts switches on HTTP status alone. Is that enough to tell the 403s apart?**

It isn't, because two specific error codes share that status. The Claude API's Archive Service Account endpoint, `POST /v1/organizations/service_accounts/{service_account_id}/archive`, can return:

- `api_key_requester_unconfirmed` (HTTP 403)
- `sandbox_egress_restricted` (HTTP 403)

Each code appears as the value of `error.details.error_code` in the response body, so read that field to learn which one you received. Keep a fallback branch as well, since any method in the Claude API, this one included, can also return the general HTTP errors. Separately, the endpoint answers with HTTP 400 when a live (non-archived) federation rule still targets the service account you are trying to archive.